A meeting-scheduling assistant discovers the user's location only after the session has begun, when the browser reports it. The developer needs the agent to know the local time zone from then on, without asking the user to type it.

Context fetched at runtime is a use for the `system.message` event in Claude Managed Agents (beta). It travels through the same call as other events you send. In the Python SDK, pass the session ID and an `events` list to `client.beta.sessions.events.send`:

```python
client.beta.sessions.events.send(
    session.id,
    events=[
        {
            "type": "system.message",
            "content": [
                {
                    "type": "text",
                    "text": "The user's current timezone is America/New_York.",
                },
            ],
        },
    ],
)
```

The event's `type` is `system.message`, and `content` is a list of text items. The time zone then applies to the accompanying turn and all subsequent turns. The agent's primary model must support mid-conversation system messages.